An entry in `read_only_repositories` describes what one Claude Tag Bundle grants: Claude may read that GitHub repository, and this Bundle gives no write access to it. The entry doesn't cancel what other Bundles grant. In any Slack channel where a different Bundle grants write access to the same repository, Claude can still write to it. The field is part of the Claude Tag API, available in beta to Claude Enterprise organizations only.